**I hid `<!-- mcp-name: ... -->` in my README like I did for my PyPI package, but MCP Registry ownership verification isn't passing for my Rust crate. What's different?**

crates.io removes HTML comments when it converts markdown to HTML. PyPI and NuGet preserve them, which is why the hidden-comment form works there. For a Cargo package, the token never appears in the rendered HTML that the MCP Registry's validator inspects.

Put the `mcp-name:` token in visible markdown text instead:

```markdown
- MCP Registry name: `mcp-name: io.github.username/widget-mcp`
```

The name after `mcp-name:` must match the server name in your `server.json`. The Registry is in preview, so breaking changes may occur before general availability.